**My dispatcher checks `caller.type` against whatever code execution version I sent. Since switching to `code_execution_20260521` it never matches. What should I compare against?**

Compare against the fixed string `code_execution_20260120`. Every `tool_use` block from the Claude API includes a `caller` field that says how the call was made. Traditional tool use looks like this:

```json
"caller": { "type": "direct" }
```

A programmatic call, made by Claude's code running in the code execution container, looks like this:

```json
"caller": { "type": "code_execution_20260120", "tool_id": "srvtoolu_abc123" }
```

The programmatic tag doesn't follow the version in your request. It reads `code_execution_20260120` even when you declared `code_execution_20260521`, so your dispatcher needs two branches: `"direct"` and `"code_execution_20260120"`.